**I went looking in the Claude Console to register a Cloud KMS key for our Claude Enterprise plan. Wrong place?**

Yes. For Claude Enterprise, an Owner or Primary Owner adds the customer-managed encryption key (CMEK) in claude.ai:

1. Under **Organization settings**, open **Data and privacy** and find **Encryption keys**.
2. Click **Add key**, enter a **Display name**, and select **Google Cloud KMS**.
3. Tick the checkbox confirming you have read the CMEK documentation, then click **Continue**.
4. Make sure the key has the **Organization label** shown in the dialog box.
5. Paste the full resource name into **Key resource name** and click **Add**.

This can't be undone. The one key covers the whole organization, can't be removed or replaced, and changes some features for every user. Deleting it makes the protected data unrecoverable.